# Troubleshooting: "Our Claude Enterprise users have usage limits, but Enterprise isn't supposed to have any"

**Symptom.** An admin reads that the Claude Enterprise plan has no per-seat usage limits, yet members of their Enterprise organization have a usage limit tied to their seat.

**Likely cause.** The absence of per-seat limits describes the current usage-based Enterprise plan, where the seat fee buys access alone and all consumption is charged at standard API rates. Some Enterprise organizations are still on an older seat-based plan. That plan assigns Standard and Premium seats, and those seats carry per-seat usage limits.

**How to check.** Go to Organization settings > Members (claude.ai/admin-settings/members). Seats named "Standard" and "Premium" in an Enterprise organization confirm the seat-based plan, and the limits are expected behavior for that plan.

**Did Anthropic alter our plan?** No. Seat-based Enterprise plans were left unchanged. The seat types, the usage limits and the usage credit options an organization has today continue until it migrates to usage-based billing. The exception is timing: an organization on Standard and Premium seats cannot stay on seat-based billing after its next contract renewal.

**If the seats are not Standard and Premium.** On the usage-based plan, admins can set spend limits for the organization or for an individual user. A spend limit is a cost control chosen by an admin, which is different from a per-seat usage limit built into the plan.